Shortening a Claude Tag Bundle's plugin or repository list is allowed under several organization restrictions, but not under all of them. Where the organization has zero data retention or a similar restricted compliance configuration, the Claude Tag API (beta, Claude Enterprise organizations only) answers every `POST` with `403`, so a replacement that merely removes entries fails just as a request that adds does. In both cases the error code is `compliance_configuration_restricted`.